**Q: Do self-hosted Claude Managed Agents need some special zero data retention arrangement on Microsoft Foundry, or does the regular one apply?**

The regular one applies to your server's model calls. With self-hosted Claude Managed Agents, legacy zero data retention (Legacy ZDR) covers the model calls that your server makes in the same way as other Foundry calls.

The condition is which Azure subscription has it. Legacy ZDR must be enabled for the subscription that holds your Foundry resource. If Anthropic enabled it on another subscription, or if you have ZDR on a Claude Console organization, that doesn't carry over. You can confirm the subscription's retention settings with your Anthropic account team or your Microsoft seller.